**The environment that Claude's computer use requires**

Computer use, the capability in which Claude requests actions such as mouse clicks and keyboard input, depends on a computing environment that can programmatically execute those actions. Claude only sends tool use requests, so something on the developer's side has to carry them out. Anthropic's reference implementation fills this role with a Docker container running Firefox.